**Q: We send Claude Code telemetry to our own collector. Is there any signal that tells me old transcripts are actually getting cleaned up?**

Look for the OpenTelemetry event `claude_code.retention_sweep`, whose `event.name` attribute is `"retention_sweep"`. Claude Code logs it once for every run of its retention cleanup sweep, the job that removes session transcripts and other application data older than the `cleanupPeriodDays` setting allows.

Two conditions apply. The machine must run Claude Code v2.1.227 or later. And the event, like all of Claude Code's OTel events, is delivered only to the telemetry backend you configured, so telemetry must be enabled with a logs exporter, for example:

```bash
export CLAUDE_CODE_ENABLE_TELEMETRY=1
export OTEL_LOGS_EXPORTER=otlp
```